A plugin in Claude Tag, the second generation of the Claude app in Slack, is a package of skills. Its job is to teach Claude how to use one specific tool or how to follow one specific process. Plugins come from two places: Anthropic supplies them for common tools, and an organization can add plugins of its own. A team whose tool is widely used may find that Anthropic already covers it, while an in-house procedure is a case for a plugin the organization adds itself.